A structural biologist has years of imaging files on the lab's Linux machine and would rather not copy them elsewhere to get help analyzing them. She asks her IT lead where the work would actually happen.

Claude Science, Anthropic's local application for macOS and Linux, runs a daemon (a background process) on whichever machine it is installed on: a scientist's laptop, a lab Linux box, an HPC login node, or a cloud VM in the organization's tenancy. Its interface opens in the browser. Installed on her lab machine, it reads her files in place, and they remain on the host.

Some data does travel. Content the agent reads as part of an analysis is sent to Anthropic's API as context, subject to the plan's data-use and retention commitments. All other traffic leaving the host is controlled by an OS-level sandbox with deny-by-default network egress.